**Q: I've got an MCP tool that returns screenshots. Does Claude in Claude Code actually look at them, or does it only get told that an image came back? And is it seeing the exact picture I sent?**

Claude does see the picture. When an MCP tool's result contains a PNG, JPEG, GIF, or WebP image, Claude Code places it inline in the conversation. That inline version isn't guaranteed to match your original, though: it may be shrunk or compressed so that it fits the model's image size limits.

From Claude Code v2.1.283 on, the original bytes are also written to a file whose path Claude receives, unless session persistence is disabled. That file is what to use when full resolution matters.